A record label wants Claude to tidy track metadata by running scripts over audio files. The quickest setup is to execute those scripts on the server that also hosts the label's storefront, under the administrator account that is already logged in.

That setup is unsafe for the Claude API's bash tool (`bash_20250124`). It is a client tool: Claude doesn't run commands itself, and the application runs whatever command Claude requests. Every command must therefore be treated as untrusted input.

The bash session belongs in an isolated environment, such as a container or a virtual machine, running as the least-privileged user that can do the work. For the label, that means a separate container holding the audio files and an account whose rights extend only to the metadata job. Command validation is useful as an added control, but isolation is the real one.